`systemPrompt` is an optional string parameter of `sampling/createMessage`, the Model Context Protocol (MCP) request in which a server asks the client to sample an LLM. It holds the system prompt that the server wants to use for sampling. The client is not obliged to pass it on as written: it MAY modify the prompt or omit it. The request is deprecated as of protocol version 2026-07-28 (SEP-2577).

```json
"systemPrompt": "You are a helpful assistant."
```